The readiness state `degraded`, when it persists on a self-hosted Claude Managed Agents Compose stack, has one known cause that also makes every turn fail. If `docker compose up` ran in a terminal where `ANTHROPIC_BASE_URL` is `http://127.0.0.1:8400`, the server calls itself instead of the Claude API. Restart from a terminal where that variable isn't set:

```bash
docker compose up -d
```

If that wasn't the cause, the server log shows what failed:

```bash
docker compose logs -f cma-server
```